# Worked example: a preflight table for a Python admin tool on Claude Platform

An internal tool calls three organization-level APIs that were in beta in late October 2026. Recording each one's conditions as data lets the tool refuse an unsupported call early. The table is the tool's own structure, not an SDK object.

```python
FEATURES = {
    "usage_cost_analytics": {
        "paths": ["/v1/organizations/analytics/usage",
                  "/v1/organizations/analytics/cost"],
        "beta": "analytics-usage-cost-2026-08-24",
        "orgs": {"console", "enterprise"},
    },
    "claude_tag": {
        "paths": ["/v1/organizations/claude_tag/"],
        "beta": "experimental-claude-tag-2026-10-21",
        "orgs": {"enterprise"},
        "scopes": ["read:claude_tag", "write:claude_tag"],
    },
    "org_webhooks": {
        "paths": ["/v1/organizations/webhooks"],
        "beta": "webhooks-2026-10-07",
        "access_by_request": True,
    },
}
LEGACY = ["usage_report", "cost_report",
          "user_usage_report", "user_cost_report"]
```

The first entry is the Usage and Cost Analytics API, launched October 29. It reports token usage and cost for Claude Console and Claude Enterprise organizations, with filtering and grouping by dimensions that include model, workspace, API key, and user or service account.

The Claude Tag API, which manages Claude Tag settings in Slack, entered beta on October 23 for Claude Enterprise organizations and was unavailable to Claude Console organizations. Calls use an Admin API key that the primary owner creates in claude.ai with either listed scope.

Organization webhooks joined the Admin API on October 20, with access requested from the Anthropic account team. They report enforcement against user profiles, which identify end customers. An organization without that access can read the `enforcement_status` and `enforcement_actions` profile fields added October 21, or list profiles with `enforcement_status[]` to find open restrictions and bans.

`LEGACY` holds the four Claude Enterprise Analytics API endpoints marked legacy on October 29, when the Usage and Cost API received the same label. The tool should warn about them and still allow them, since all stayed supported and migration guides existed.